Two Claude models with different input prices can charge the same amount for cached tokens. Claude Opus 5.6 has a $4 / MTok base input price and a 5% rate, giving $0.20; Claude Mythos 5.2 has $8 / MTok and a 2.5% rate, also giving $0.20. The 2.5% rate extends to Claude Fable 5.2, Fable 5.1 and Mythos 5.1, the 5% rate to Claude Opus 5.5, Sonnet 5.6 and Sonnet 5.5, and remaining models pay 10%. The model-dependent figure in question is the prompt caching read price.